Claude Haiku 5.5 has the same per-message effort coverage as Claude Sonnet 5.5 and Claude Opus 5. All three accept this beta mid-conversation effort change in the Messages API on the Claude API, Claude Models on Google Cloud (Anthropic managed and Google managed), Microsoft Foundry (hosted on Anthropic and hosted on Azure) and Claude Platform on AWS. None of the three is listed on Amazon Bedrock or Amazon Bedrock (`bedrock-runtime`). Thinking must not be off: a 400 error results from `thinking: {"type": "disabled"}` on Opus 5 or Haiku 5.5, and from `thinking: {"type": "between_tools"}` on Sonnet 5.5.